**`prUrlTemplate` in Claude Code**

`prUrlTemplate` is a Claude Code setting in the Git and attribution group. It points PR (pull request) links at an internal code-review tool instead of github.com. The key can go in any settings file, which means user settings at `~/.claude/settings.json`, project settings at `.claude/settings.json`, local settings at `.claude/settings.local.json`, or the managed settings an organization deploys.